**Q: Could someone walk me through this Compliance API error piece by piece? I can't tell which list describes my key.**

```text
Missing required scopes. Got: ['read:compliance_activities'] Needed one of: ['read:compliance_user_data', 'read:org_audit']
```

This is a 403 of type `permission_error`. The list after `Got:` describes your key: it shows the scopes, or permissions, held by the key you sent in `x-api-key`. Here that is only `read:compliance_activities`.

The list after `Needed one of:` describes the endpoint. Read endpoints use this label, and a single scope from the list is sufficient. Delete endpoints use a different label, `Needed:`, followed by the scope that the delete requires.

Read these labels while debugging, but have your code match on the status code and `error.type`, because message text might be reworded over time.